**How do I block one dangerous MCP tool and keep everything else?**

*The GitHub server has `delete_repository`. I want that gone, but I don't want to list every other tool.*

You only need to list the one you're blocking. In Claude Managed Agents (beta), tools from a Model Context Protocol (MCP) server are enabled by default, so leave `default_config` out of the `mcp_toolset` and mark the unwanted tool with `enabled: false`:

```json
{
  "type": "mcp_toolset",
  "mcp_server_name": "github",
  "configs": [{ "name": "delete_repository", "enabled": false }]
}
```

All remaining tools on the `github` server stay enabled. To disable more, add further entries to `configs`, each using the bare tool name the server reports.